Priya, a backend developer at a logistics firm, used to reach the internet through the office proxy without configuring anything. Her company then removed `managed-settings.json` from laptops and began managing Claude Code from the Enterprise Admin Console, where developers receive settings by signing in. The proxy and the company certificate had been set in that old file.

The console can't set proxy and certificate variables for Claude Code, so from now on each developer sets them. Priya sets `HTTPS_PROXY` for the proxy and `NODE_EXTRA_CA_CERTS` for the certificate, either in her shell or in her own settings file. Her administrator should check the old managed settings for these variables before removing them, and should explain in the sign-in message to developers how to set the proxy or certificate.